Ravi, a site reliability engineer, left a Claude Code conversation working in the background on a log-parsing job. He remembered that trying to reopen such a conversation used to produce a refusal, so he always stopped it first.

That step depends on the version. When the conversation you resume with `claude --resume` or `/resume` belongs to a background session that is still running, Claude Code now opens the running session itself. Before v2.1.285, Claude Code refused and told you to open the session with `claude attach <id>` or to stop it first with `claude stop <id>`.

On v2.1.285 or later, Ravi can run:

```bash
claude --resume <session>
```

With `--bg` on the command line, the resume is a background dispatch instead. Piped input or output, or flags such as `--model`, also keep Claude Code from opening the running session.